An editor plugin written in Java might display a token total beside the text that a user is about to send to Claude Opus 5.6. The plugin gets that total by describing the model and messages in one object, sending it to the Claude API, and reading a `long` from the reply.

```java
MessageCountTokensParams countParams = MessageCountTokensParams.builder()
    .model("claude-opus-5-6")
    .addUserMessage(draftText)
    .build();

long tokens = client.messages().countTokens(countParams).inputTokens();
```

`draftText` is the user's string. In the Claude Java SDK the describing object is `MessageCountTokensParams`, the call is `client.messages().countTokens(...)`, and the accessor for the total is `.inputTokens()`.